**What is lost when a Managed Agents session is deleted**

Deleting a session in Claude Managed Agents removes the files that the session produced, because those outputs are scoped to it and share its lifetime. An input that you uploaded yourself is unaffected and survives the deletion. The difference is that an upload made through the Files API is an independent resource, which stays in place and which you may delete whenever you choose.